A grant writer at a small museum has two documents due. One is a blank page that needs a first version, and the other is a rambling proposal whose sentences run long and whose parts are out of order. He wants help with both, but he does not want his text overwritten before he has seen what would change.

Claude for Google Docs, part of the Claude for Google Workspace add-on (in beta), covers both jobs. For the blank page, it drafts from scratch. For the proposal, it tightens wording and structure. Its changes arrive as a suggestion, which the writer reviews and then either applies or dismisses, so the decision on each edit is his. With the add-on installed, he opens the document and chooses Extensions, then Claude, then Open Claude.